A genealogy app lets hobbyists ask Claude to trace an ancestor through public web records using `web_search`, a tool that Anthropic's servers run. On tangled family lines the write-up sometimes stops with no conclusion, and the app still labels it finished.

The app should check `stop_reason` in the Claude API response. Server-executed tools run in a server-side loop with an iteration limit. If the model is still iterating when it hits that cap, the response carries `stop_reason: "pause_turn"` instead of `"end_turn"`. A paused turn means the work is incomplete.

To continue, the app sends the conversation again with the paused response included, and the model picks up where it left off. The paused response has to be part of that next request, not left out. No `tool_result` block is involved, since an application never constructs one for a server tool.